# Frontmatter in Claude Code Slash Commands

A Claude Code slash command is defined by a Markdown file whose body is the prompt. The file may open with YAML frontmatter, a block of metadata set between two `---` lines ahead of that prompt. The fields are specified in frontmatter-reference.md, a reference file that belongs to the command-development skill of the plugin-dev plugin, in the GitHub repository anthropics/claude-plugins-official.

```markdown
---
description: Brief description
allowed-tools: Read, Write
model: sonnet
argument-hint: [arg1] [arg2]
---

Command prompt content here...
```

No field is required, and a command with no frontmatter still works. Each field has a defined behavior when it is left out.

**`description`** is a string that says what the command does and appears in `/help` output. Without it, the first line of the command prompt is used. About 60 characters is the recommended maximum for `/help` display.

**`allowed-tools`** restricts or specifies the tools that the command can use. When it is absent, the command inherits the conversation's permissions.

**`model`** is a string that chooses which Claude model executes the command. Its values are `sonnet`, `opus` and `haiku`, and omitting it means the command inherits the model from the conversation.

**`argument-hint`** is a string that documents the expected arguments for users and for autocomplete. It takes the form `[arg1] [arg2] [optional-arg]`, as in `argument-hint: [pr-number]`, and it has no default.

The four defaults come from three places: the tools and the model come from the conversation, the description comes from the prompt itself, and the argument hint is simply empty.